**I've used plenty of APIs, so I'm assuming one Canva design equals one API call when budgeting for canva-creator. Correct?**

That undercounts by a factor of about five. According to the gotchas file of canva-creator, a skill in Anthropic's small-business plugin, each design costs roughly 5 API calls, covering autofill, export and polling. The same file says Canva caps API usage at 100 requests per minute per token. The totals climb quickly once several candidate designs are made for each calendar row: a 10-row campaign with 4 candidates per row generates 40 designs and about 200 API calls. Parallelism makes the math worse. In the file's bad example, firing 4 candidates for 8 rows in parallel sends about 160 calls in 90 seconds and hits the rate limit on post 5.